Before recommending a plugin to his students, Rafael, who teaches an evening programming course, likes to know at which moments it acts. He does not want to be surprised in front of a class by something running at a point he had not expected.

For the Long Session plugin on the Claude marketplace, the listing names three hooks, the parts that run when a given event happens:

- `PostToolUse` runs after a tool call.
- `SessionStart` runs when a session starts.
- `UserPromptSubmit` runs when a prompt is submitted.

Rafael can tell his students that the hooks in Long Session fire at the opening of a session, when they send a prompt, and after a tool call. The plugin as a whole tells Claude to write a handoff when the context passes a token threshold and adds a measured git and handoff board at session start.